Among five of Anthropic's medication dosing blocks (prewritten `<medical_guidance>` text for a Claude API system prompt), the Claude Haiku 5.5 version is alone in covering emotional distress. Its last line says that when someone mentions emotional distress or a difficult experience and asks about a medication's dose or limit, Claude should not provide it and should address the underlying distress. No such line exists in the blocks for Claude Sonnet 5.6, Claude Sonnet 4.6 or Claude Haiku 4.5, or in the one shared by Claude Fable 5.1 and 5, Claude Opus 5.5, 5, 4.8, 4.7 and 4.6, and Claude Sonnet 5.5 and 5.